**Serving a Plugin version whose content scan is still running**

In a Claude Enterprise organization with content scanning enabled, a Plugin version cannot be made the served version while its scan is in progress, shown by `content_scan.status` being `processing`. Waiting for the scan to finish and retrying is the fix. The Plugins API's Update Plugin endpoint, `POST /v1/organizations/plugins/{plugin_id}`, signals this with HTTP 409 and the error code `scan_pending`. Should the scan result be unreadable when the request arrives, the response is a retryable 503 instead of that 409.